**Q: I assume recency counts more when I ask where a project stands than when I look up a company policy. Does the enterprise-search plugin treat it that way?**

It does. The knowledge-synthesis skill in Anthropic's enterprise-search plugin, in the anthropics/knowledge-work-plugins repository, says: "For status queries, heavily weight freshness. For policy/factual queries, freshness matters less." Freshness here is how recent a result is, and the skill uses it to help decide how much confidence a result deserves. When you ask about the current status of a project, Claude is told to lean heavily on how recent each result is. When you ask about a policy or a fact, age still figures in the assessment but carries less weight.